**Q: I figured Morgan Stanley Fund Services just wanted Claude to automate a few repetitive tasks. Isn't that the whole goal?**

Its chief executive described a larger one. Jessica Zoob, Chief Executive Officer of Morgan Stanley Fund Services (MSFS), said in Anthropic's December 18, 2026 article: "Our ambition is to agentify the business, not just automate individual tasks." MSFS provides back-office operations for hedge funds. At that date it was embedding agents powered by Claude Opus 5.5 across daily reconciliations, monthly net asset value (NAV) processes, investor servicing, financial reporting, and tax. Zoob's statement expresses the business's ambition for the agents.